**Troubleshooting: Claude's web fetch tool refuses a URL that works in a browser**

*Symptom.* A Messages API request with the web fetch tool, which retrieves webpages and PDFs for Claude, returns a result with the `error_code` `url_not_in_prior_context` or `url_not_allowed`.

*If the code is `url_not_in_prior_context`.* For security, the tool fetches only URLs that already appeared in the conversation. Three places qualify: user messages, client-side tool results, and earlier web search or web fetch results. These places do not qualify:

- Claude's own output
- the system prompt
- results of other server-side tools, such as code execution, the MCP connector or tool search

When the URL lives in the system prompt, repeat it in a user message. If it did appear in a qualifying place, inspect the optional `url_sources` parameter on the tool, which can switch sources off. A URL seen only in an excluded source gets the same error.

*If the code is `url_not_allowed`.* The address was blocked by a rule. One group of rules is domain filtering, which includes your organization's settings. The other group is Anthropic-side restrictions, such as private addresses, `robots.txt`, and URLs that seem to carry a credential you did not provide.

The credential rule has its own logic. A URL that appears to contain an API key, a password or a similar secret is refused unless that credential appears in the system prompt or in the text of a user message. A credential found only in a tool result does not count, even though tool results can supply ordinary URLs. Putting the URL in a user message makes it fetchable.